A developer at a small wholesale business keeps getting sales spreadsheets with questions attached, and she wants a chat window where colleagues can drop a file and ask for themselves. The assistant-ui quickstart in Anthropic's claude-quickstarts repository, under `managed-agents/assistant-ui`, is a runnable version of that idea: a spreadsheet analyst in a chat window.

It has two parts. assistant-ui is the whole frontend, supplying the composer where you type, the thread, the sidebar and the tool cards. The whole backend is one Claude Managed Agents session per conversation; Managed Agents are agents Anthropic runs for you, with server-side sessions. That session holds the transcript, runs `bash` with pandas in a sandbox, and streams every step back as events. She would drop in a CSV, ask a question, and approve each shell command inline before it runs.